**Do I have to pass every ID into `handle_item()` by hand?**

No. On `EnvironmentWorker`, the SDK helper for self-hosted Claude Managed Agents (beta), `handle_item()` (TypeScript: `handleItem()`; Go: `HandleItem()`) processes one already claimed work item and accepts four values. Any that you omit is read from the matching environment variable.

| Python | TypeScript | Go | Variable |
| --- | --- | --- | --- |
| `work_id` | `workId` | `WorkID` | `ANTHROPIC_WORK_ID` |
| `session_id` | `sessionId` | `SessionID` | `ANTHROPIC_SESSION_ID` |
| `environment_id` | `environmentId` | `EnvironmentID` | `ANTHROPIC_ENVIRONMENT_ID` |
| `work_secret` | `workSecret` | `WorkSecret` | `ANTHROPIC_WORK_SECRET` |

The `ant beta:worker poll --on-work` poller supplies the first three variables to your script. It doesn't set `ANTHROPIC_WORK_SECRET`, the work item's secret for its session, so provide that one yourself.